**How to probe a new model: steps drawn from Ramp's first trials of Fable**

In the Ramp episode of Office Hours with Boris Cherny, Ramp CTO Rahul Sengottuvelu and host Boris Cherny, creator of Claude Code at Anthropic, each described what they did when they first used the model Fable. Their accounts can be arranged as a procedure.

1. **Pick a job whose result can be measured.** Sengottuvelu wanted a use case he could verify empirically. It had to be a large piece of code that Fable wrote and he had not read, and it had to sit in a non-product place. He chose CI, in Ramp's testing suite, where plenty of data could show whether the code behaved as it should.

2. **Run it in shadow.** Shadow here means running beside the existing system. He said the code had run that way for a few weeks and was consistently faster than Ramp's current implementation.

3. **Hand over deep problems.** Ramp has a large monolithic Python codebase. Sengottuvelu told Fable to fix all its import cycles and to make the app lazy, since booting involves an enormous number of Python modules. By his account Fable made a lot of progress on both, and much of the code was merged.

4. **Note where the model breaks.** He argued that knowing this boundary matters a great deal, because those problems are what Ramp wants its people to attempt on the next release.

5. **Keep a standing set of tests.** Cherny gives his own tests to every model that comes out. No earlier model managed all of them, he said, and Fable was the first that did. When Fable struggled, he used a dynamic workflow, in which Claude orchestrates a bunch of subagents.